**Questions and Answers on the Cowork Memory Plugin**

*Where does the idea behind Cowork Memory come from?*
Cowork Memory is a plugin in the Claude marketplace that offers memory lasting across Cowork sessions. Its listing names claude-mem as the inspiration and says that the plugin was rebuilt natively for Cowork.

*What is included in the plugin?*
The package contains seven skills and one hook. In the order listed, the skills are cowork-mem, do, knowledge-agent, make-plan, mem-search, smart-explore and timeline-report. The hook is named PostToolUse.

*When does the hook run?*
PostToolUse runs after a tool call.

*Which skill helps someone understand a project or codebase?*
That is smart-explore. It explores a project or codebase with memory as its guide. The listing says to use it when the user says things like "explore this project", "understand the codebase", "give me an overview" or "catch me up on this project".

*Which skill shows what happened over time?*
The timeline-report skill covers this. It generates a chronological report of what happened across sessions, and it is meant for requests like "what have we done this week", "give me a history" or "what changed recently".

*How do smart-explore and timeline-report differ?*
Their subjects are different. The subject of smart-explore is the project or codebase, which it explores with the help of memory. The subject of timeline-report is the series of sessions, whose events it reports in time order. A user who wants to understand the codebase would be served by the first, and a user who wants the week's history would be served by the second.